**Which move raises a Claude eval score more dependably?**

Stepping up to a more capable Claude model while leaving effort alone improved quality in each pair that was measured. Raising effort while leaving the model alone has a shakier record, with gains that follow the setting only weakly. A cost search that skips cells must base its skipping on the sturdier pattern. The model × effort staircase walk is built that way: its pruning logic depends on the tier ordering and puts no weight on effort as a source of quality.